**Compliance API integrations with security tools**

The Compliance API, which carries Claude activity feed events, chat data and file content, can be integrated with the security and review tools an organization already runs. Four categories apply: CASB (cloud access security broker), DLP (data loss prevention), eDiscovery and SIEM (security information and event management) tools. Many vendors of these tools have built integrations on the Compliance API, and they are listed in the article Get started with Claude Compliance API integrations.